The per-message form of effort on the Claude Messages API preserves the prompt cache. This distinguishes it from the top-level effort, where a change made mid-conversation can invalidate all or part of the cache. The benefit has a condition attached: it holds only on the models and `thinking` settings that accept the per-message form, so support has to be confirmed for the app's own combination.